In-Call Assist is one of two key Claude-powered solutions that SK Telecom (SKT) deployed in its customer service operations, the other being Post-Call Processing. As described in Anthropic's case study, In-Call Assist provides agents with real-time document search and answers, delivers relevant information automatically, and reduces the cognitive burden on overwhelmed agents.